The message prefix `Requests sent from a sandbox with restricted network access are not allowed to use this endpoint.` does not identify the failing call by itself. The Claude API uses it under two statuses for code in a `limited` cloud sandbox of Claude Managed Agents (beta, header `managed-agents-2026-04-01`). Paired with 403, it marks a request that creates or updates a vault or vault credential. Paired with 400, it marks another call that is restricted with 400. Either way, the call should move out of the sandbox.